To keep storage tidy, a developer at a meal-delivery company wrote an import filter for the Claude organization's security records. It keeps only the values known on the day it was written and spots automatic changes by a service name.

That filter is fragile, because new values can appear in the fields of Security posture activities from the Compliance API Activity Feed. Two changes make the security information and event management (SIEM) rules hold up.

First, automatic changes are identified by `actor.type`, as in `actor.type != "system_actor"` to exclude them, and not by the value of `actor.service`.

Second, an activity stays even when no rule lists its `control`, `action`, or `status` value. A new `action` value can record an acceptance of risk, and a filter of known values would discard exactly that activity.